Everyone at a municipal parking-permit office calls the mail machine by a short alias, `mailbox1`, so the developer entered that alias when configuring email on the self-hosted Claude Managed Agents server. The mail server's certificate lists `smtp.example.org` and nothing else. The server log reports `the certificate is not valid for the configured host`.

The message describes a mismatch of names: the value in `mail.host` isn't among those on the certificate that the mail server presents. Setting `mail.host` to a name that is on the certificate, `smtp.example.org` here, resolves it, and a server restart follows. This differs from `the certificate is signed by an authority this host does not trust`, which concerns who issued the certificate and has its own fix.